**Making prompt edits reach a resumed session while iterating**

While tuning prompt wording in the Claude Agent SDK, a developer may want every edit to apply to a session being resumed. Turning recording off does this, because Claude Code then rebuilds the system prompt for each request. The switch is `snapshot`, set to false on the prompt's object form, preset or custom. In Python:

```python
system_prompt={
    "type": "preset",
    "preset": "claude_code",
    "append": "Label issues by component and severity.",
    "snapshot": False,
}
```

TypeScript takes the same field on `systemPrompt`. Minimum versions are `claude-agent-sdk` v0.2.153 for Python and `@anthropic-ai/claude-agent-sdk` v0.3.257 for TypeScript. Production apps should leave recording enabled.